**We budget our nightly job against the Compliance API's rate limits. I assume plugin reads come out of that budget, since they use the same key?**

They don't. Read calls to the Plugins API are counted against the Admin API's rate limits, even when a Compliance Access Key authenticates them. The Plugins API is part of the Admin API, and a Compliance Access Key with `read:compliance_org_data` is simply allowed to call its read endpoints while the Compliance API is on. So when your job lists a Claude Enterprise organization's plugins, retrieves versions, downloads version files or lists plugin marketplaces, plan that traffic around the Admin API limits. Those calls are not charged to the Compliance API's limits.